A weather data company wants its command-line tool to answer setup questions with references. The Go program finds the relevant passage before calling Claude, and the developer wonders whether to send the passage in one turn and the question in another.

One user message holds both. This is retrieval-augmented generation (RAG), where the application supplies retrieved text for the model to answer from. The Claude API carries that text in a `search_result` block. In the Anthropic Go SDK pattern, `anthropic.NewUserMessage` receives the search result followed by the question as a text block:

```go
anthropic.NewUserMessage(
    anthropic.ContentBlockParamUnion{OfSearchResult: &anthropic.SearchResultBlockParam{
        Source:    "https://docs.example.com/auth",
        Title:     "Authentication",
        Content:   []anthropic.TextBlockParam{{Text: "Send the API key in the Authorization header."}},
        Citations: anthropic.CitationsConfigParam{Enabled: anthropic.Bool(true)},
    }},
    anthropic.NewTextBlock("How do I authenticate?"),
)
```

The message goes into `Messages` on `anthropic.MessageNewParams`. In the reply, each `TextBlock` carries its cited text on `Citations`, which the tool prints as references.